**Resuming a deferred call when its tool is gone (Claude Code)**

Normally, running `claude -p --resume <session-id>` on a session with a deferred tool call fires the `PreToolUse` hook again for that call. If the resumed session lacks the tool, as happens when the MCP server that provides it isn't connected, the hook is never invoked. The calling process can find out which tool is absent by reading `deferred_tool_use` in the result, and it can recognize the situation by this value:

```text
"stop_reason": "tool_deferred_unavailable"
```